An application that logs which model wrote each reply has two questions to answer when it uses server-side fallback, the Claude API beta that hands refused requests to another model. Who produced the returned message? The response's top-level `model` field says so. Did a fallback model run at all? If the requested model answered, `content` has no `fallback` blocks and the attempt list shows no fallback attempt. The marker to check for is an entry in `usage.iterations` whose `type` is `fallback_message`.